Getting a deferred server tool such as web search to run in the Claude Messages API requires answering only the calls that your own code handles. In this Python SDK sketch, `execute_tool` is your function, and `messages` and `tools` come from the previous request:

```python
results = [
    {"type": "tool_result", "tool_use_id": block.id,
     "content": execute_tool(block.name, block.input)}
    for block in response.content if block.type == "tool_use"
]
messages.append({"role": "assistant", "content": response.content})
messages.append({"role": "user", "content": results})
response = client.messages.create(
    model="claude-opus-5-6", max_tokens=1024, messages=messages, tools=tools
)
```

The assistant content and `tools` stay unchanged, and the waiting call receives no result. That is the continuation for a mixed `tool_use` response when the Resumable Messages beta is off.